**Budgeting a sprint for a genealogy site's upgrade**

A genealogy site uses Claude Sonnet 5 to turn family-tree data into short biographies. Its lead has blocked out two weeks to rewrite the prompts for Claude Sonnet 5.5, and also wants the new model to take on a very hard, long-running agent job: restructuring the site's entire record-matching system.

The rewrite probably isn't needed. Existing Claude Sonnet 5 prompts should perform well on Claude Sonnet 5.5 without changes, and the prompting patterns for Claude Sonnet 5 remain a reasonable starting point. The biography prompts can move over as they stand.

The restructuring job is a separate decision. For the hardest long-horizon work, where a difficult task stretches over an extended run, an Opus model is the better choice than Claude Sonnet 5.5.